**Is `cache_missed_input_tokens` present on every cache miss reason?**

*I was going to make it a required field in my parser.*

Make it conditional on `type`. Cache diagnostics on the Claude API defines `cache_miss_reason` as a discriminated union with six types, and the token estimate accompanies four of them, each tied to one part of the request:

| Type | Request part that diverged |
| --- | --- |
| `model_changed` | `model` |
| `system_changed` | `system` |
| `tools_changed` | `tools` |
| `messages_changed` | `messages` |

For those four, `cache_missed_input_tokens` estimates the input tokens that fell after the divergence point. The remaining two types, `previous_message_not_found` and `unavailable`, signal that no comparison was produced, so they identify no divergence point in your request.